**Persistent storage for a plugin command**

Commands that must keep data, such as analysis results for later comparison, can write it to a folder within their Claude Code plugin's own directory. Anthropic's example grants `allowed-tools: Bash(*), Read, Write` and uses the plugin-directory variable `${CLAUDE_PLUGIN_ROOT}` in a bash line that makes a cache folder and records the date:

```markdown
!`mkdir -p ${CLAUDE_PLUGIN_ROOT}/cache && date > ${CLAUDE_PLUGIN_ROOT}/cache/last-run.txt`
```

This is Pattern 5, "Plugin Data Management", in the command-development skill of the plugin-dev plugin.